"I switched it on, so why did nothing fan out?" asks the developer of a sports-league scheduling assistant, after it handled a whole season's fixtures on its own.

With multiagent orchestration in Claude Managed Agents (beta), the `multiagent` block of the agent's definition sets what the agent can use. The agent determines when to use it. Enabling dynamic workflows, programs that run many agents in the background, makes a workflow run possible without forcing one.

Guidance belongs in the system prompt, which should say when to use a run:

```text
Use a workflow run when asked to check fixtures for every division.
Answer questions about a single match yourself.
```

The developer has a second control as well: the agent can be limited to agents that the developer lists, such as a venue checker and a referee planner.